The last `assistant` turn matters to a Claude API on-demand compaction request (beta `compact-2026-09-04`), which asks for a summary of the conversation. If that turn ends in a tool call with no result yet, the API returns a 400, so send the turn's tool results and then compact. On a model with preserved thinking, a different 400 says a thinking block is `bound to a different conversation`. It means that a thinking block in the request failed the prefix check. Handle the error in code, then compact.